The freee plugin is an entry in the Claude plugin marketplace on claude.com, where it is described as freee's official plugin. It lets Claude work with freee Accounting, freee HR, freee Invoice and other freee products. The connection runs through the freee Remote MCP server, so Claude reaches these products over MCP. The marketplace page for the plugin carries an "Add to Claude" link for installing it.